**New to tracing here. When Claude talks to my MCP server, is it just the tool calls that get recorded, or the setup chatter too?**

Both are recorded. On December 15, 2026, API tracing, which exports OpenTelemetry spans for the Claude API, began covering the requests and notifications that the API sends to your MCP servers. Examples include `initialize`, `tools/list`, and `tools/call`.

Each request or notification has its own MCP client span, on the Messages API and in Claude Managed Agents sessions alike. Your server also receives a `traceparent` value, and that value references the MCP client span. It tells you which span in your traces corresponds to the request that your server handled.